One application may send Messages API traffic to the Claude API, Claude Platform on AWS, Claude Models on Google Cloud (Anthropic managed), and Microsoft Foundry. If those requests attach remote Model Context Protocol (MCP) servers through the beta MCP connector, each of them needs a beta header, and a value that all four platforms accept saves choosing one per platform. Two values meet that condition: `mcp-client-2026-11-21` and `mcp-client-2025-11-20`. The older `mcp-client-2025-04-04` header is deprecated.